`fileSuggestion`, the Claude Code setting that supplies `@` file path autocomplete from your own command, is accepted in any settings file: user, project, local, or managed. Being accepted doesn't guarantee that your command runs. Under the status line and file suggestion gates, Claude Code either turns the command off or runs only a value from managed settings, which an organization deploys. In both cases it skips your value and gives no warning.